An animation studio reviews work in progress remotely. The director shows moving clips from her screen rather than slides, and she asks whether the studio's review app, built on the Zoom Video SDK for Web, has a setting for moving footage.

It does. `stream.enableOptimizeForSharedVideo(true)` optimizes a screen share for video content such as movies and animations. Two companion methods report on the feature: `isSupportOptimizedForSharedVideo()` says whether the optimization is supported, and `isOptimizeForSharedVideoEnabled()` says whether it is currently on.

```javascript
const isSupported = stream.isSupportOptimizedForSharedVideo();

await stream.enableOptimizeForSharedVideo(true);

const isOptimized = stream.isOptimizeForSharedVideoEnabled();
```

The names are easy to mix up. The support check spells it `Optimized`, while the enabling call and the status check spell it `Optimize`. Only the enabling call is awaited in the partner-built Zoom plugin's screen-share guide.